A data engineer new to the Anthropic SDK for Rust can't see why request values are constructed in different ways.

The CLAUDE.md guide in anthropic-sdk-rust sets the pattern. A type requiring two or more values has a `builder()`, which sets each by name, and no `new()`. A type whose only value is a boolean, a date or nullable has no `new()` either. A tagged union that callers send has a function for each variant that takes at most four values, no two of one type:

```rust
ContentBlockParam::text("Hi")
```

The spec's `x-stainless-rust-positional-constructor` makes exceptions. Where `new()` exists, it takes required values as `impl Into<…>`, in the spec's order. Optional values are chained setters, which usually take an `Option` too. A number or boolean that is sent takes its exact type, because `true` converts into a number.